Omar's token endpoint turns away any caller that lacks client credentials, and he was looking for a place to give Claude a client secret. Meanwhile each grant attempt was rejected.

No secret is involved. With Claude Tag's federated agent access, Claude sends an authorization server neither a `client_id` nor a client secret, so Omar's endpoint has to accept the grant without client authentication. The request is a form-encoded `POST` with the header `Accept: application/json` and these parameters:

* `grant_type=urn:ietf:params:oauth:grant-type:jwt-bearer`
* `assertion`, which holds Claude's identity token
* `resource` and `scope`, if Omar set them

He configures the endpoint to take this JWT bearer grant and to verify the token in `assertion`.